**Three sample commands for a Zoom chatbot**

A list of commands, a "Pong! 🏓" reply and a set of demo buttons are the three command responses built into the sample Team Chat bot from the Zoom plugin (anthropics/knowledge-work-plugins). They are triggered by text containing `help`, `ping` or `demo`, checked in that order and in any letter case because the text is lowercased before `includes` runs. The demo uses `sendMessageWithButtons`. When nothing matches, the bot repeats the input:

```javascript
else {
  await sendTextMessage(toJid, accountId,
    `You said: "${cmd}"\n\nType "help" to see available commands.`
  );
}
```

This if/else chain is the "simple command router" inside `handleBotNotification`.